There is no testers-only stage for the **Continue with Claude** dialog box once Anthropic has enabled it for a connector, so problems with this beta sign-up flow are best found beforehand. You can rehearse without starting a review, and the dialog box reappears every time you click **Connect** or **Test again**. The place for this is the connector's test page on claude.ai, which you should use before requesting that sign-up from your connector be turned on.